**Can I count on `prefix_mismatch_behavior` on Microsoft Foundry?**

*We use `"drop_block"` on the Claude API today and are adding Foundry for Claude Mythos 5.1. I assume betas are the same everywhere?*

Don't assume it for this one. `thinking.block_binding.prefix_mismatch_behavior`, which controls how thinking blocks that fail the history-editing check are handled, depends on the beta `thinking-binding-controls-2026-08-01`. That beta is available on the Claude API, Claude Platform on AWS, Bedrock and Vertex. Foundry availability is unconfirmed.

The check itself does apply to every account on Claude Mythos 5.1 on Foundry, so keep the other recovery ready: strip the named thinking block and all later ones (all of them, if the history has `role: "system"` messages or consecutive same-role messages), then retry once.